**Workload Identity Federation in the Claude Code Base Action**

Workload Identity Federation is an authentication method that the Claude Code Base Action (`anthropics/claude-code-base-action`) supports instead of a static API key or OAuth token. The action fetches the workflow's GitHub OIDC token, and the Claude Code CLI then exchanges that token for a short-lived access token. The job must have the `id-token: write` permission, as in the README's example:

```yaml
permissions:
  contents: read
  id-token: write
```